**How VS Code users press a mod's button**

Clicking it, or pressing Enter after it has focus: those are the ways to press a button that a Claude Code mod draws in the VS Code extension. A shortcut set with `hotkey` won't work there, because the extension disregards that prop on the `Button` element, along with `plain`, `autoFocus`, `action`, and `hover`. It disregards `variant` and `role` too. Authors of mods (plugins that return element trees from `ui.render` hooks) should expect VS Code to treat all seven as unset.